Can an interceptor meant for one Claude request run outside the client's usual interceptors? In most Anthropic SDKs the added middleware always lands after the client's middleware, so it runs inside. One SDK works by list position: for that request you provide a complete new list of handlers (its term for middleware), and a handler's place in the list decides when it runs. That SDK is C#. A timing handler listed first wraps a logging handler listed second, and reversing the two entries reverses the nesting.